CData Connect AI is described in its Claude marketplace listing as "the only managed MCP platform built with semantic intelligence". MCP is the Model Context Protocol. The listing says that this semantic intelligence understands the metadata of a customer's data and the relationships across systems, and it gives multi-source analysis as the purpose. The word "only" is the listing's own claim about the product.